**Q: Is there a fixed index in the Claude response's `content` array where the tool call lives?**

No position is guaranteed. A Messages API response might contain text blocks ahead of the `tool_use` block (the block that carries Claude's tool call), so `response.content[0]` could be text. Scan the array and select by the block's `type`. In Python:

```python
tool_use = next(block for block in response.content if block.type == "tool_use")

print(tool_use.name)   # which tool to run
print(tool_use.input)  # structured arguments
print(tool_use.id)     # unique ID of this call
```

Those three attributes cover the rest of the exchange. Use `name` to pick the function, pass `input` to it, and copy `id` into the `tool_use_id` field of the `tool_result` block that returns the output.